**There's no `last_id` in my attachments response. How do I keep going?**

Project and attachment lists in the Claude Enterprise Compliance API use a page token. The `first_id`/`last_id` cursors belong to chats and the Activity Feed. Take the opaque `next_page` value from the response and send it as the `page` query parameter:

```bash
curl --fail-with-body -sS -G \
  "https://api.anthropic.com/v1/compliance/apps/projects/claude_proj_01KGp4eZNug9ri4kE35RSppq/attachments" \
  -H "x-api-key: $ANTHROPIC_COMPLIANCE_ACCESS_KEY" \
  -H "anthropic-version: 2026-10-21" \
  --data-urlencode "page=$NEXT_PAGE"
```

Here `NEXT_PAGE` holds that token. Repeat until `has_more` is `false`. Page size is no stopping signal, because a page can hold fewer than `limit` entries, or none, while `has_more` is still `true`.